**My router switches on exact strings. Will an `enum` value come back as written?**
*If "Billing" turns into something slightly different, my switch statement breaks.*

With structured outputs (JSON-Schema-constrained responses) on a model such as `claude-sonnet-5-6`, the output matches `enum` and `const` values exactly. Some rules and limits differ on Claude 5.5 and earlier models, so check those separately.

```json
{ "type": "string", "enum": ["Billing", "Shipping", "Returns"] }
```

`const` does the same job for one fixed value. Both keywords accept only strings, numbers, booleans and nulls. Complex types inside an enum, such as a whole routing object per choice, get a 400 error, so have the schema list simple labels and map each label to its object in your code.